A shopping cart or dashboard widget stands for one piece of state, so only its most recent copy should remain interactive. Claude, however, leaves earlier copies of an MCP App live when it calls the same tool again in a conversation. The fix is to have the server issue an ordering key, let the copies compare keys over `BroadcastChannel`, and have the older ones turn themselves off. That technique is called MCP App instance supersession.